**We pick a subset of tools per turn to keep things lean. Is that hurting prompt caching?**

Yes. When cache diagnostics on the Claude API finds that the `tools` array differs from the previous request, it reports a `cache_miss_reason` of type `tools_changed`. Adding or removing tools between turns triggers it, and so does sending the same tools in a different order. A subtler cause is a tool's `input_schema` JSON being serialized non-deterministically, for instance with keys in a varying order.

Within a cached conversation, send the same tool list on every turn, keep its order fixed, and serialize the schemas deterministically, for example by sorting their keys.